Some identity providers publish no `.well-known` discovery document. For a remote MCP server configured through `managedMcpServers` in Claude Desktop on 3P with "Bring your own client" OAuth, the administrator covers that case by entering the two addresses directly: `oauth.authorizationUrl` and `oauth.tokenUrl`. The two keys must appear together, and the entry also needs a client ID in `oauth.clientId`. When the provider does serve a discovery document, these keys are not meant to be used.